Which authentication header belongs on a pause request depends on the credential you hold for your self-hosted Claude Managed Agents server. By default the server has no single sign-on, so the server API key goes in `-H "x-api-key: $ANTHROPIC_API_KEY"`. Once you're using a single sign-on token, drop that header and send `-H "Authorization: Bearer $ANTHROPIC_AUTH_TOKEN"` in its place. Make the same swap in later requests, such as the one that unpauses the agent.